A team that is about to run a retro or plan a launch may want one shared surface for laying out ideas, with Claude taking part too. Claude has a named kind of artifact for that purpose, a board used by the whole team. It is a beta feature and needs a paid plan. That shared board is Claude Whiteboards.